**How a Managed Agents custom tool describes its inputs**

The parameters that a custom tool accepts are described in JSON Schema, always with the top-level `type` set to `"object"`. A `properties` map and a `required` array of strings are both optional, and either can be null. In the agent object from the beta Claude API endpoint `POST /v1/agents` (sent with `managed-agents-2026-04-01`), this schema sits beside the tool's `name` and `description` on a `tools` entry marked `type: "custom"`. The field is `input_schema`, and its smallest form is:

```json
"input_schema": { "type": "object" }
```